# Troubleshooting: claude.ai usage limits still apply after pointing Claude Code at an LLM gateway

**Symptom.** A developer has set `ANTHROPIC_BASE_URL` to the company's LLM gateway, a service that forwards model requests to a provider. Claude Code requests show up at the gateway, yet the developer is still held to the usage limits of a claude.ai subscription, and usage is billed under that subscription.

**Cause.** The base URL is the only thing configured. Without a gateway credential or company sign-in, `ANTHROPIC_BASE_URL` does not displace the subscription. Traffic is routed through the gateway, but the claude.ai login saved on the machine stays the active credential, which brings its limits and its billing along.

**Fix if the traffic should leave the subscription.** Obtain a gateway credential from the organization and supply it through a gateway credential variable or `apiKeyHelper`. While either of these is active, requests are sent with that credential rather than the claude.ai login, and the subscription's usage limits stop applying to them.

**Fix if the traffic should stay on the subscription.** No credential change is needed on the developer's machine, but the gateway has work to do. When it passes subscription-authenticated Claude Code requests on to Anthropic, it must forward two things:

- the `Authorization` header
- the OAuth capability in the `anthropic-beta` header

Ask the gateway operator to confirm that both reach Anthropic.

**What to check first.** Determine whether a gateway credential variable, `apiKeyHelper` or company sign-in is in place alongside the base URL. Seeing requests at the gateway proves only that routing works. It does not show which credential they carry.